Going back to the first step is the wrong reaction when setup refuses to proceed because a Claude Enterprise MCP tunnel already has two certificates. A certificate authority (CA) replacement interrupted this way is resumed, not repeated. Hold on to the old CA's fingerprint as you recorded it, free a slot under the limit of two, and continue from **Run setup**.